Chatting with Claude Opus 5 on claude.ai or in one of the Claude apps means talking to a model that has been given a system prompt, and that prompt is not secret. A curious user or developer can read the wording for themselves. To do so, visit https://platform.claude.com/docs/en/release-notes/system-prompts/overview#claude-opus-5, the Claude Opus 5 entry in the system prompts release notes.